A team that builds a recipe-planning app is moving one of its Claude Platform workspaces onto a key that the team controls. The engineer in charge opens the workspace's settings and finds no place to choose a key. A colleague's screenshot of another workspace shows one, so the engineer assumes the page is broken and reloads it several times.

Reloading won't help. The missing control is the **Encryption key** setting, which belongs to customer-managed encryption keys (CMEK). Only a workspace that retains data has this setting, so a workspace that doesn't retain data offers no such option.

The engineer should select **Standard data retention** for the workspace first. That choice makes it a workspace that retains data, which is the condition for having the **Encryption key** setting.